The jurisdiction delta check is a step in the saas-msa-review skill of Anthropic's claude-for-legal repository. It exists because a team's playbook applies one governing-law preference globally while enforceability varies materially from place to place. The check tells Claude to compare the SaaS contract's actual governing law against the top divergences before accepting playbook positions at face value. If a playbook position is unenforceable, restricted or subject to statutory override under that law, Claude flags the conflict and tags it `[jurisdiction — verify]`.